Context for an individual deal in Anthropic's claude-for-legal corporate-legal plugin is stored at `~/.claude/plugins/config/claude-for-legal/corporate-legal/deals/[code]/deal-context.md`, and that file is produced when setup runs with the `--new-deal` flag. The user's finished practice profile goes to `~/.claude/plugins/config/claude-for-legal/corporate-legal/CLAUDE.md`, with its sections arranged according to the template kept at `${CLAUDE_PLUGIN_ROOT}/CLAUDE.md`. Both files are written by the plugin's setup skill, cold-start-interview.